A game studio's bug-report bot relies on a server run by another company. That operator adds tools from time to time, and the lead engineer wants to look at each one before the bot can use it.

In Claude Managed Agents (beta), every tool that a Model Context Protocol (MCP) server exposes is enabled by default. Reversing the default in the `mcp_toolset` entry solves the problem:

```json
{
  "type": "mcp_toolset",
  "mcp_server_name": "github",
  "default_config": { "enabled": false },
  "configs": [
    { "name": "get_issue", "enabled": true },
    { "name": "add_issue_comment", "enabled": true }
  ]
}
```

With `default_config.enabled` set to `false`, tools the operator adds stay off until the engineer reviews them and lists them in `configs`. The same pattern helps when a server exposes many tools and the agent needs only a few.